**We review video work remotely, with producers, presenters and people giving feedback, and each group needs different controls. Which macOS Video SDK scenario in the Zoom plugin fits?**

Creative studio review rooms is the match. In the Zoom plugin, a partner-built Claude plugin in the anthropics/knowledge-work-plugins repository on GitHub, this macOS scenario pairs high-quality desktop video previews with remote collaboration. It also calls for role-based controls, meaning controls that depend on the part a person plays in the session, and it names three roles: speakers, producers, and reviewers. Your presenters would correspond to speakers, and the people giving feedback would correspond to reviewers. It is the fourth of the plugin's five macOS scenarios.